**Q:** I cloned anthropics/claude-quickstarts and found a CLAUDE.md under `managed-agents/self-hosted-sandboxes/`. What's it for, and how is it different from the READMEs?

**A:** That file, `managed-agents/self-hosted-sandboxes/CLAUDE.md`, is the runbook for four demos that run Managed Agents sessions on infrastructure you control: `docker/`, `docker-memory/`, `archil/` and `openshell/`. They are called poller demos because a host process polls a self-hosted environment, which acts as a work queue, and runs each claimed session in its own sandbox. The runbook holds the operating steps for setting a demo up, getting it working and debugging it. For the design, read the `README.md` in that directory and the one in each demo's directory.